**Troubleshooting: The Follow-Up Call After Running Tools (Claude on Amazon Bedrock)**

**Situation:** A Python server using Claude on Amazon Bedrock received a tool request, ran the tool and called Claude again, but the final answer is not working as intended. Three parts of the follow-up request are worth inspecting.

**Check 1: Are the tool schemas in the second request?** A tool schema describes a tool to Claude. The original schemas must accompany the tool results. If they are missing, Claude is confused by the tool references already in the conversation history and does not understand what a tool such as `get_current_datetime` does. With the `chat()` helper from Claude Academy's Amazon Bedrock course, the call looks like this:

```python
text, parts = chat(messages, tools=[get_current_datetime_schema])
```

**Check 2: Is Claude's own tool request in the history?** Print the `messages` list. A full exchange runs user question → assistant tool request → tool results → final assistant response, so three messages should be present before the follow-up call in the single-tool example. If the list jumps from the question straight to the results, the assistant message was skipped. That message carries a text part and a `toolUse` part, and it belongs ahead of the tool results. The course stores it with its `add_assistant_message()` helper.

**Check 3: Is each `toolResult` complete?** A `toolResult` part reports the outcome of one tool request. Confirm that it contains all three items:

- a tool use ID that matches the ID of the original request
- the actual output from running the tool
- a status that indicates success or error